**Q: Still on Claude Opus 4.7, planning a jump to Claude Opus 5.6. Do both take a task budget, and on which platforms?**

Both do, and their platform coverage is identical. Claude Opus 4.7 and Claude Opus 5.6 support task budgets (beta) through the Messages API on the Claude API, Claude Platform on AWS, Claude Models on Google Cloud (Anthropic managed and Google managed) and Microsoft Foundry hosted on Anthropic.

The one gap is Microsoft Foundry hosted on Azure, where neither model is listed. The Opus choices for task budgets there are Claude Opus 5.5, Claude Opus 5 and Claude Opus 4.8. A task budget is the advisory token target for a full agentic loop, set in `output_config.task_budget`, and it needs the beta header `task-budgets-2026-03-13`.